**Avoiding sign-in failure with a routed authorization server**

Sign-in to an MCP server on a Claude Enterprise MCP tunnel can fail when the server's metadata omits the hostname of the route to its OAuth authorization server. This concerns authorization servers that are internal or whose source-IP allowlist blocks Anthropic, and that have a route along with split metadata. A listed hostname means the ordinary connector steps apply, while an absent one means editing the metadata. Look in the MCP server's `/.well-known/oauth-protected-resource` document, at `authorization_servers`.